**Code review: a tunnel token rotation script for MCP Tunnels**

A teammate submitted this script to rotate the tunnel token in a Helm deployment of MCP Tunnels (private beta), which gives Claude access to MCP servers in a private network.

```shell
helm upgrade mcp-tunnel \
  oci://us-docker.pkg.dev/anthropic-public-registry/charts/mcp-tunnel \
  -n mcp-tunnel \
  --reuse-values
```

**Comment 1: nothing is rotated.** Rotation has three parts: increment `tunnel.tokenVersion` in the values file, generate a fresh Tunnels API token, and pass that token to the upgrade as `api.token`. The script does none of them.

**Comment 2: the chart is unpinned.** With no `--version`, Helm fetches whichever chart is newest in the registry, and that may not be the version we reviewed.

**Comment 3: drop `--reuse-values`.** Because Helm deep-merges map fields, anyone who later reuses this pattern to delete a route will see the deletion silently fail. A complete `values.yaml` avoids the problem.

Revised version, to be run after the `tunnel.tokenVersion` bump:

```shell
read -rs API_TOKEN && export API_TOKEN

helm upgrade mcp-tunnel \
  oci://us-docker.pkg.dev/anthropic-public-registry/charts/mcp-tunnel \
  --version 0.1.0 \
  -n mcp-tunnel \
  -f values.yaml \
  --set api.token="$API_TOKEN"
```

**Comment 4: add a revocation step to the runbook.** The API token must be revoked when the upgrade completes. Although `--set` spares us from writing it into the values file, Helm still stores it in the `sh.helm.release.v1.*` release history Secrets. Those Secrets are unencrypted at rest by default, which leaves the token recoverable from the cluster for as long as it stays unrevoked.